After a freelance editor joined the marketing channel as a Slack guest, Claude stopped replying there. Carlos, the admin, wants to know why.

Claude Tag, which is Claude working in a team's Slack channels, is following `How should Claude work in channels with guests`, on the scope's Advanced tab. There are three values:

- `Restrict` is the default: no replies where a guest is present.
- `Channel only` answers using just what is set directly on the channel, and applies only to scopes set to `New`.
- `Full access` uses everything the scope provides, though workspace search is off while a guest is present.

Guests can read what Claude Tag posts under either of the last two. Carlos should also know that this setting governs Slack Connect channels, those shared with another company, where either non-default value lets Claude Tag answer with limited access.